An environment service key, supplied as `ANTHROPIC_ENVIRONMENT_KEY`, is the credential that a self-hosted Claude Managed Agents worker (beta) on the Claude API uses for ordinary queue work. It allows two actions: polling the environment's work queue and submitting results back to sessions. Each key covers one environment's queue only, so the number of sessions a key can reach follows from how you split workloads across environments. Workers on a cloud platform authenticate with that platform's credentials instead.